**Surely AES gave up some quality to get its audits done so fast with AI?**

Anthropic's case study says it did not: AES has seen a 10-20% improvement in audit accuracy with its Claude-powered agents on Google Cloud. Dr. Marwan Sherri, Data Scientist at AES, credited the agents' attention to detail, saying, "These agents can't make mistakes due to their focus on details." That statement is Sherri's own view of the agents. The case study links the accuracy gain to safety, a core value at the energy company, and to reliable protection for its employees and assets.